"Accessing Claude with the API" is the first module of the Claude Academy course "Claude with Google Cloud's Vertex AI". Its lessons are Accessing the API, Vertex AI Setup, Making a request, Multi-turn conversations, System prompts, Temperature, Response streaming, Controlling model output and Structured data. A quiz on accessing Claude with the API follows those lessons.